A data analyst at a university is building a spreadsheet import of what each staff role may do. Before writing her parser, she needs to know how the reply is laid out at its outermost level.

The documented example of a 200 response from the Claude Compliance API's List Compliance Role Permissions endpoint shows three top-level fields:

```json
{
  "data": [
    {
      "action": "claude_code",
      "resource_id": "a1b2c3d4-e5f6-4789-a012-3456789abcde",
      "resource_type": "organization"
    }
  ],
  "has_more": true,
  "next_page": "cGFnZV90b2tlbl9leGFtcGxlXzE3MzQ1Njc4OTA="
}
```

The permissions are not a bare list. They sit inside `data`, an array of permission objects, so her spreadsheet rows come from there. Beside it, `has_more` is a boolean, `true` in this example, and `next_page` is a token string. Her parser therefore reads one array, one true-or-false value and one string from the outer object.